**What kinds of emails does Migma make, and how do I fix one I don't like?**

Migma, the email marketing plugin for Claude, creates three kinds of email: campaigns, welcome series and transactional emails. Previews appear directly in the Claude conversation, so you see a draft where you asked for it. There are two ways to revise. You can ask for changes in plain language, for example by telling Claude to shorten the opening paragraph. Or you can open any email in Migma's visual editor and adjust it by hand.